If you have MCP (Model Context Protocol) servers defined in the Claude Desktop chat app and want them in the Claude Code CLI, you can copy them over. The two are separate apps, and the chat app's servers are in `claude_desktop_config.json`. On macOS or WSL, this command copies them into the CLI:

```bash
claude mcp add-from-claude-desktop
```